The Sentry plugin can be added to Claude Tag in one of two ways. If the connect form for the Sentry connector offers to include the plugin, leave that box selected. If the form makes no such offer, add the plugin on Claude Tag's Skills and plugins tab. The plugin matters because it lets Claude know how to call Sentry's API.